**Decision guide: which lever fits a support assistant's problem?**

An interactive support assistant built on the Claude API can fall short in different ways. The matches below rest on the evaluation set of the Claude Cookbook guide on retrieval augmented generation (July 2, 2024), whose descriptions apply to Claude 3-era models.

**If unusual tickets reach the wrong team, supply edge-case examples.** Edge cases are tickets that fall outside the typical patterns. Giving a Claude 3-era model examples of them can raise its performance at routing support tickets.

**If the answer depends on something that your code must do, handle tool use.** Suppose that the application offers a tool for looking up an order. The sequence has two halves:

- Claude decides that the tool can help and constructs a tool use request. The API response signals this with a `stop_reason` of `tool_use`.
- The application pulls out the tool input, executes the tool on the client side, and sends the results back to Claude.

The second half is the application's responsibility.

**If customers wait too long before a reply begins, look at TTFT.** This metric captures how long the model takes to generate its first token. It forms one part of overall latency, and it is particularly important for how responsive an interactive application feels.